**Microsoft Foundry (hosted on Azure): async compaction models**

Microsoft Foundry (hosted on Azure) supports background compaction, a Messages API beta in which a summary is produced while the conversation continues, on these models only:

- Claude Opus 5.5, Opus 5, Opus 4.8
- Claude Sonnet 5.6, Sonnet 5.5, Sonnet 5
- Claude Haiku 5.5

Foundry hosted on Anthropic lists more, including the Claude Fable models and Claude Mythos 5.2, 5.1 and 5.